While reviewing the history-saving code for her property-maintenance bot, Ingrid finds a filter that stores only the parts of Claude's replies that a person can read. The bot uses the Claude API with Claude Sonnet 5.5, extended thinking and a few tools. A teammate wrote the filter on the theory that unreadable data has no use.

Claude's reasoning comes back in two block types, `thinking` and `redacted_thinking`. The content of a `redacted_thinking` block is not human readable, yet both types have to be preserved in the conversation history and passed back unchanged on each follow-up request. Display code can treat them differently, as in this Python example:

```python
for block in response.content:
    if block.type == "thinking":
        print(block.thinking)
    elif block.type == "redacted_thinking":
        print("Redacted thinking block")
```

What gets stored and resent is a separate matter. Ingrid should keep all of `response.content` as the assistant turn, in its original order.